**Q: Getting Zoom error 4700 about scopes. User-level OAuth token, and I'm passing the user's ID in the path. What's wrong?**

The user ID in the path is a known cause. The Zoom Plugin's API Architecture reference lists this as a common error: using a `userId` with a user-level OAuth token returns this response from the Zoom REST API.

```json
{
  "code": 4700,
  "message": "Invalid access token, does not contain scopes."
}
```

The fix it gives is to replace the `userId` with `me`, the keyword that resolves to the authenticated user in user-level OAuth apps. A request for that user's meetings then becomes `GET /v2/users/me/meetings`.